Organization Admin is the role that a person must hold to apply to Anthropic from a software vendor's link for zero data retention or Enterprise Frontier Safeguards (EFS, beta). It is needed in the company's organization on the Claude API and in every organization already linked to it in the Verification Portal. An individual account can't apply. The applicant signs in with a work email address on the company's domain, and the security contact, reachable 24/7, also has to be on that email domain.